## Help desk thread: "Session B can't see what session A just saved"

**Developer:** We run Claude Managed Agents on a self-hosted environment with the Python `EnvironmentWorker`. Two sessions in separate sandboxes attach the same memory store. A saved a note, and B looked a few seconds later and found nothing. This worked on cloud.

**Platform engineer:** Start by confirming the save. The worker puts each store directory in the file tools' `allowed_roots`, so the agent handles memories with plain `read`, `write`, `edit`, `glob` and `grep`. Those calls show up in the event stream as ordinary tool events. Also check how A attached the store, because `access: "read_only"` places it in `read_only_roots`.

**Developer:** The store isn't read-only, and I can see the `write` event.

**Platform engineer:** Then it's timing. Each sandbox holds a working copy, and the store at Anthropic is the source of truth. The worker reconciles after tool calls, no more than once per sync interval, which is 15 s by default. It uploads what the agent changed and writes remote changes to disk. A has to sync and then B has to sync before the note arrives, typically well under a minute. Cloud sessions see each other's changes almost immediately, which is the difference you noticed.

**Developer:** Several minutes and many tool calls later, still nothing.

**Platform engineer:** Look for `.anthropic-memory-store` in each sandbox's store directory. The worker won't sync a directory when that marker file is missing or altered.

**Developer:** Our cleanup job removed dotfiles in A's sandbox.

**Platform engineer:** Exclude the marker from that job. To check whether an upload landed, open the store in the Console. Viewing, editing, memory versions and redaction work the same as for cloud sessions.